/actvox-setup is one of three slash commands in the ActVox plugin for Claude. It works in three stages. First it interviews the user about how the team works, then it proposes a structure for the ActVox workspace, and finally it builds that structure. The building stage is conditional: it happens only after the user says yes to the proposal.